Claude API cost changes that trade intelligence for savings need an eval before they can be applied and measured. The `/claude-api cost-optimize` workflow contains a minimal recipe for making one, but a project may want something more thorough. When the missing eval is what blocks measurement of the cost levers and a fuller one is wanted, the command to run is `/claude-api build-eval`.